The WordPress plugin for Claude works, according to its Claude marketplace listing, with any site built on WordPress.com or through the Jetpack plugin. Setup consists of authenticating through WordPress.com, which establishes the connection. After that step, the user can start chatting to build or manage the site.